**Q: I uploaded my readings and typed "organize these papers." Claude gave me a tree of topics. I wanted to see the disagreements. What did I do wrong?**

The wording steered it. A plain "organize these papers" tends to produce a topic tree. To get a map of the debate, ask Claude who is agreeing with whom and where the disagreements are. That phrasing makes Claude cluster the papers by argument, which is what produces tension lines, the connections drawn between camps that disagree. A prompt along these lines works:

```
Can you map out who's actually agreeing with who and where the real disagreements are? I can't tell anymore which papers are building on each other and which are talking past each other.
```